Dev joined a product team last week and wants Claude to check a spec that lives in Notion. He has no idea whether the team's Slack channel is hooked up to Notion at all, and he'd rather not hunt through old messages to find out.

Claude Tag can answer this itself. In the channel where he plans to run the review, Dev posts:

```text
@Claude what can you access from this channel?
```

That message is how to check a channel's connections, meaning the outside tools Claude can read from there. For a document review, Dev is looking for a Knowledge and docs connection, the category that covers tools like Notion, Google Drive, and Confluence.

If the one he needs isn't there, an admin can add a connection that the channel is missing, so his next message goes to the admin.